A summer intern exports a retailer's figures to Excel and sees a column headed 2,021, a loss written as -$15.0 and a dollar sign on the store count. He senses that these look wrong but does not know the conventions. The datapack-builder skill, part of the investment-banking plugin in Anthropic's financial-services GitHub repository, spells them out in the final delivery checklist for its data pack workbooks.

Years display without commas: 2020, 2021, 2022. Financial data carries $ signs, as in $50.0 or $125.5. Operational metrics, which count things, carry none: 100 stores, 250 employees. Percentages appear as 15.0% or 25.5%. Negatives go in parentheses, so the loss is $(15.0) rather than -$15.0. For the intern's year column, the skill's fix is text or custom format, which prevents the comma from being inserted.